**Q: Our learning team asked me to pull a list of who's enrolled in Claude Academy. I'm new to the Admin API. Is there a permission for that, and would I get emails to match against our own records?**

Yes to both. An Enterprise Admin API key holds scopes, which are named permissions, and the one you want is `read:academy`. A key that has it can read Claude Academy enrollments through the Admin API, and what it can read includes members' email addresses.

Whether you can select the scope yourself depends on your role. The primary owner can select it. An organization owner is limited to Compliance API scopes and has to ask the primary owner for `read:academy`.